A freelancer quoting a fixed price for a wedding-planner app on iOS 27 needs to tell the client what is out of scope. The app will reach Claude through Claude for Foundation Models, the beta Swift package for Apple's Foundation Models framework.

Six Messages API features are named as unavailable through the package:

- prompt caching controls (caching is applied automatically, with no configurable TTL or breakpoint placement)
- stop sequences
- batch processing
- the Files API
- token counting
- beta headers

The quote should not present these six as the whole set. The package surfaces only what Apple's Foundation Models provider protocol can express, so any other feature without a representation in that protocol is missing as well. The freelancer lists the six and adds a clause excluding anything else that Apple's protocol cannot represent.